A graduate researcher in a computer vision lab wants to run her own model on the video of people in a Zoom call, and she would like each person shown in an individual window across her three monitors. Both needs lead to the same recommendation in the Zoom plugin's Meeting SDK (Windows) skill, which is part of Anthropic's knowledge-work-plugins repository: the Self-Rendered approach, meaning `IZoomSDKRenderer` with raw data. The skill recommends it for apps that need participants in separate windows and for apps doing computer vision or machine learning on the video. The alternative, SDK-Rendered with `ICustomizedVideoContainer`, offers no raw frames, and its video elements are only regions inside one container. She enables `ENABLE_CUSTOMIZED_UI_FLAG`, calls `createRenderer()` and `subscribe(userId)` for each participant, and calls `StartRawRecording()` so frames start arriving. Each frame comes as `YUVRawDataI420*`, with width, height and rotation metadata.